**Q: I'm new to writing plugin files. What has to go in the frontmatter at the top of an agent, skill or command file in claude-for-legal, and can my description span several lines?**

Frontmatter is the block of metadata fields at the start of the file, and the requirements in anthropics/claude-for-legal depend on the file type. An agent definition in `agents/*.md` needs both `name` and `description`. A skill file, `skills/<name>/SKILL.md`, needs `description`. A command file in `commands/*.md` also needs `description`. Long descriptions are allowed: multi-line ones use a `>` block scalar, and the repository's CLAUDE.md says that `claude plugin validate`, the schema validation command, parses these correctly.